**Can I just swap the old issuer for the new one?**

*Split metadata on a Claude Enterprise MCP tunnel gives us a new `issuer`. My plan is to replace the expected value in our MCP server's token check and call it done.*

Add the value rather than replacing it. If your authorization server puts `issuer` in its tokens, the MCP server has to accept both the old value and the new one, which is the route's tunnel hostname.

A second change might apply. Look at the redirect that follows sign-in. Any `iss` value in it (defined by RFC 9207) must exactly match the new `issuer`, or Claude refuses the sign-in.

Make whichever changes apply before you edit the documents. If your server adds its own issuer to that redirect, as Keycloak does, use the **Tunnel OAuth configuration** connector setting instead.